The **Add** button above the **Repositories** table in Organization settings > Claude Ship adds repositories to Claude Code Review after setup. It opens the **Add a repository** dialog, where an Owner or Claude Ship admin selects repositories and clicks the button that adds them, labeled **Add 2 repositories** when two are selected. For an organization's first repositories, the **Choose what Claude does on these repositories** dialog comes next. Its button reads **Turn on** or **Done**, and Code Review is on after either is clicked.